**Should my script keep retrying a `404` from the Access Transparency inclusion endpoint until it succeeds?**

That depends on where the index came from. On `GET /v1/compliance/transparency_log/inclusion` (beta), a `404` means that the latest published checkpoint, Anthropic's signed statement over the log's entries, does not cover the position you sent in `leaf_index`.

For an index read from `transparency_log_leaf_index` on an event that the Activity Feed served, the error is transient. A covering checkpoint is published shortly, so retry after a short delay.

Any other uncovered position, such as an index that the feed never served, gets the same `404`, with no promise that a covering checkpoint is ever published. The response does not say which case applies, so your script has to know whether the index came from a served event.